**Q: One of my Anthropic clients runs a noisy background job. Can I silence its OTel spans and keep tracing everything else?**

Yes. Pass `open_telemetry=False` to that client's constructor in the anthropic Python SDK, and OpenTelemetry spans are turned off for that one client:

```python
import anthropic

traced_client = anthropic.Anthropic()
quiet_client = anthropic.Anthropic(open_telemetry=False)
```

The setting is per client, so `traced_client` keeps emitting spans into the global tracer provider you registered with `trace.set_tracer_provider(provider)`. There is no need to remove that provider or change its span processors. To confirm the settings a client ended up with, read its `open_telemetry` attribute, which shows constructor arguments merged with the `ANTHROPIC_OPEN_TELEMETRY*` environment variables. SDK tracing is in beta.